**When a BAA blocks a Workspaces API request**

A Business Associate Agreement (BAA) does not cover Enterprise Frontier Safeguards. For that reason, an organization that has a BAA can see a request to the Claude platform's Workspaces API rejected with HTTP status 400, with nothing changed. The organization has to carry out the change in the Claude Console instead, confirming that no protected health information (PHI) will be sent to the Workspace. The rejection is identified by the error code `baa_confirmation_required`.